**`/mnt/memory/`: what fills it in each environment type**

`/mnt/memory/` is where a Claude Managed Agents (beta) session finds its `memory_store` resources. In a `cloud` environment Anthropic provides `/mnt/memory/<name>/` as a live FUSE mount. In a `self_hosted` environment the directory `/mnt/memory/<store-name>/` is a downloaded copy, which `EnvironmentWorker` creates and then syncs on an interval. Only the Python, TypeScript or Go version of that SDK worker does this; the `ant` CLI worker doesn't. Self-hosted sessions on Claude Platform on AWS and on Claude Models on Google Cloud (Anthropic managed) get no memory stores at all.